Overlapping confidence intervals on the starting score and the best round's score mean that an eval cannot show a Claude-powered app improved. A paired test over cases that fails to reach significance means the same. Either finding leads to a direct statement that the gain is indistinguishable from zero, along with advice not to merge. The quantity being checked is measured on held-out test cases, from baseline to winning round, and `/claude-api hillclimb` treats this test-score delta as its result.